The system that signs a workload's JWT sets the ceiling on how trustworthy federated access to the Claude API can be. Brief token lifetimes help after a leak by limiting the damage, but they do not make the setup secure without further measures. A team should therefore keep using its identity provider's own safeguards, such as audit logging, workload identity binding and conditional access, as additional layers of defense alongside Workload Identity Federation.